The streaming tool runner is a beta helper in the Claude API Go SDK for streaming with tools. It builds each message for you and runs the tool calls in that message automatically, while your code still sees the events. The runner lives under `client.Beta.Messages`; `tools` is a `[]anthropic.BetaTool` and `params` is a `BetaMessageNewParams`.

```go
runner := client.Beta.Messages.NewToolRunnerStreaming(tools, anthropic.BetaToolRunnerParams{BetaMessageNewParams: params, MaxIterations: 5})
for events, err := range runner.AllStreaming(ctx) {
    if err != nil { log.Fatal(err) }
    for event, err := range events {
        if err != nil { log.Fatal(err) }
        fmt.Print(event.Delta.Text)
    }
}
```